# Checklist before sending the first customer to approve billing

Use this list for an app on Claude Platform OAuth. Endpoints and behavior can change during its beta, and it might not be suitable for production use.

**Scope**

- [ ] The request asks for `billing:attribution`, by itself or as `billing:attribution offline_access`. This scope creates a connection that lets you bill the customer's Claude organization for Claude API requests the customer directs you to make.
- [ ] No code still sends `org:billing_attribution`, which is deprecated.

**Redirect URIs**

- [ ] The `redirect_uri` is identical to a registered URI. Registering `https://app.example.com/oauth` does not cover `https://app.example.com/oauth/done`, because prefixes and wildcards are not matched.
- [ ] The app's registered URIs number 10 or fewer.
- [ ] Each URI uses HTTPS and has no fragment. HTTP is allowed only for local development on `localhost`, `127.0.0.1`, or `[::1]`.
- [ ] Developers whose local port changes use a registration such as `http://localhost:*/callback`. An asterisk in the port of a local-development URI matches any port and is the only exception to exact matching.
- [ ] Testers know that `auth.claude.com` does not redirect the browser for an unregistered `redirect_uri`. Errors reach your callback only when the URI matches.

**Code exchange**

- [ ] The server keeps the PKCE code verifier and the `redirect_uri` until the callback, since the exchange needs both:

```bash
curl https://auth.claude.com/v1/oauth/token \
  -H "Content-Type: application/json" \
  -d '{
    "grant_type": "authorization_code",
    "code": "CODE_FROM_CALLBACK",
    "redirect_uri": "https://app.example.com/oauth/done",
    "code_verifier": "PKCE_CODE_VERIFIER",
    "client_id": "YOUR_CLIENT_ID",
    "client_assertion_type": "urn:ietf:params:oauth:client-assertion-type:jwt-bearer",
    "client_assertion": "JWT_FROM_IDENTITY_PROVIDER"
  }'
```

- [ ] The `redirect_uri` in this body is the same one sent in the authorization request.